Centralized oversight of credentials, execution, usage and costs for IT and Security teams, with no limit placed on who can build, is a claim made under the heading "Maintain visibility and control" in a Claude Marketplace listing. The product it describes is Tines 3B, an enterprise AI platform in which Claude powers the applications, agents and workflows.